**A working model for a first skill**

Kwame coordinates volunteers at a food bank and wants Claude to produce shift schedules the same way every week. He is facing an empty file and doesn't know how the folder should be laid out.

What he is building is a custom skill, a folder with a `SKILL.md` file of instructions that Claude loads for matching tasks. Anthropic's skills repository at github.com/anthropics/skills has working skills that he can read and copy, including `brand-guidelines`, `internal-comms`, `pdf`, and `skill-creator`. These four range from instructions only to instructions with reference files and scripts.

He should copy an example's structure and not its contents. That means keeping the folder layout and the frontmatter (the part of `SKILL.md` that names and describes the skill) and replacing the instructions with his own scheduling steps. His folder's name has to match the `name` field in `SKILL.md`.